**My setup script for Bedrock ZDR aborts on any AWS error. Which errors can it ignore, and which need a human?**

Two errors have known meanings when you request zero data retention (ZDR) access on Amazon Bedrock from the AWS CLI, and they call for opposite handling.

`FeatureEnabled`, returned by `aws iam enable-outbound-web-identity-federation`, is harmless. It says that outbound identity federation is already on in the account, so the script can carry on to the access request.

`ResourceNotFoundException`, returned by `aws bedrock start-trusted-access-program-account-application` for the `anthropic-zdr-platform` program, needs a person. It means that AWS doesn't offer the program to this account. Stop there and send the AWS account ID to your Anthropic account team.